# Worked example: does this Claude Tag Bundle hold the Plugin we expect?

An engineer wants to confirm that a particular Plugin, `plugin_01JyHfbRkZvD1gW7oTqXc3Ne`, loads for her team's Claude Tag sessions. Her team's sessions can use the Bundle `capp_011CZkZjLP1cWxj5EtMmdgbq`. Because the Plugins held by a Bundle load in the sessions able to use that Bundle, she needs to see what the Bundle holds.

She calls Get Bundle Plugins, a beta organization endpoint of the Claude API, with `BUNDLE_ID` set to the Bundle's identifier and `ANTHROPIC_API_KEY` set to her key:

```bash
curl https://api.anthropic.com/v1/organizations/claude_tag/bundles/$BUNDLE_ID/plugins \
    -H 'anthropic-version: 2026-10-21' \
    -H 'anthropic-beta: experimental-claude-tag-2026-10-21' \
    -H "Authorization: Bearer $ANTHROPIC_API_KEY"
```

The API responds with status 200:

```json
{
  "bundle_id": "capp_011CZkZjLP1cWxj5EtMmdgbq",
  "plugin_ids": [
    "plugin_01JyHfbRkZvD1gW7oTqXc3Ne"
  ],
  "type": "bundle_plugins"
}
```

The identifier she was looking for is the only entry in `plugin_ids`, so the Bundle holds that Plugin and it loads in sessions that can use the Bundle.

Later a colleague adds another entry to the Bundle in claude.ai. When the engineer repeats the call, the array has a second string, and it does not begin with `plugin_`. This is not a sign of a broken response. Entries normally carry the `plugin_` prefix, but one added in claude.ai can take a different form, so she counts it as the Bundle's second Plugin.